A retired bus driver keeps hearing his grandson talk about how websites find each other, and every article he opens assumes he already knows the jargon. He wants the version a small child could follow. The eli5 skill is written for that request. It belongs to the eli5 plugin in the GitHub repository anthropics/claude-plugins-community, and its file is eli5/skills/eli5/SKILL.md. The skill's description opens with "Explain a topic like I'm a 5 year old." The description then names two occasions for using the skill: when the user types /eli5 <topic>, or when the user asks for a dead-simple picture explainer of how something works. The driver can therefore type `/eli5 how does DNS work`, or ask in his own words for a dead-simple picture explainer of the topic.